**Q: I updated our custom manifest for the Claude for Microsoft 365 add-in, and users still get the old settings. Is there a diagnostic tool, and can I test a manifest before pushing it to the whole tenant?**

One command handles both:

```
/claude-for-msft-365-install:debug
```

Custom manifest deployment is where most issues with the add-in surface. The typical symptoms are an add-in that does not appear, old configuration after an update (your case), and failed sign-in, and the command diagnoses these. It can also sideload and validate a manifest locally, so you can check the file before a tenant-wide upload.